**Why does Claude Fable 5 offer to hand off to a new session?**

*Our harness shows the model how many tokens it has left, which I thought was good practice so it can plan. In a very long session it offered to summarize and start fresh.*

That countdown is the likely cause. In very long sessions, Claude Fable 5 occasionally proposes a new session, volunteers to summarize and hand off, or cuts its own work short. The most frequent trigger is a harness (the code that runs the agent) displaying a remaining-token countdown to the model. Where you can, keep explicit context-budget counts out of what the model sees. If the numbers have to stay, add a prompt line reassuring it that context is ample and that it should continue.